"Customer without EFS" is the treatment a platform applies to customers it can't serve under Enterprise Frontier Safeguards (EFS). During onboarding it applies in three cases. The first is a customer who has no direct agreement with the platform. The second is a customer missing from Anthropic's eligibility list, for as long as Anthropic hasn't approved them. The third is a customer whose user profile shows `rejected` in `programs.efs.status` (`Programs.Efs.Status` in C# and Go).